# Porting note: moving a Claude Tag admin tool from Java to PHP

This note lists what changes and what stays put when a tool built on the Claude Tag API (beta, Claude Enterprise organizations only) is rewritten from the Java SDK to the PHP SDK.

## Names

| API name | Java | PHP | C# and Go, for reference |
| --- | --- | --- | --- |
| `environment_id` | `environmentId` | `environmentID` | `EnvironmentID` |
| `guest_policy` | `guestPolicy` | `guestPolicy` | `GuestPolicy` |
| `reply_mode` | `replyMode` | `replyMode` | `ReplyMode` |

Of these three, only the environment name differs between Java and PHP, and only by its last letter's case. Search for `environmentId` explicitly.

## Behavior to preserve

**The container.** Settings travel in a `settings` object (C# and Go call it `Settings`). Update Slack Channel and Update Slack Workspace can't be sent without it; for Set Up Slack Channel it is optional. One set of change rules covers all three operations, so one builder function can serve them.

**Absent versus `null`.** Check how the new code serializes an untouched field. These bodies do different things:

```json
{"settings": {"enabled": true}}
```

```json
{"settings": {"enabled": true, "environment_id": null}}
```

The first leaves the stored environment alone. The second clears it, and the channel or workspace goes back to inheriting. Two cases have their own rules for `null`: the reply mode and a restricted pool. Blank `instructions` clear the instructions as well.

**Environment validation.** The setting picks where sessions run. Accept both prefixes: `env_` for an active environment and `ccpool_` for a self-hosted runner pool. Carry over both error branches: `404` for an environment or pool that the organization doesn't have, and `400` for an archived environment. Restricted pools follow separate rules.